When a workload's request is about to be forwarded through Anthropic's Sandbox Runtime (srt) in standalone proxy mode, the choice to let it out is made outside the proxy. A separate process, which the embedding host runs, judges each such request first, and nothing leaves without its allow. That process is called the decider, and the proxy that consults it, holding no policy itself, is `srt-proxy`.